**Q: I expected the mabl MCP server to have a single edit tool for tests, something that changes both the steps and the metadata. Is that how it's set up?**

The mabl plugin's tool list in the Claude marketplace shows two separate editing tools for tests: `edit_mabl_test_metadata` and `edit_mabl_test_steps`. They appear among six editing tools for the mabl MCP server:

```
edit_mabl_data_table
edit_mabl_environment
edit_mabl_flow_steps
edit_mabl_plan
edit_mabl_test_metadata
edit_mabl_test_steps
```

The other four are named for data tables, environments, flow steps and plans. Each of the six starts with `edit_mabl_`. Editing is one of the four activities in the mabl plugin's tagline, "Author, run, edit, and analyze end-to-end tests."